The `Ask` render site is the place in the terminal where a Claude Code mod can draw above the permission prompt. It requires Claude Code v2.1.333 or later. A mod is a plugin that runs code inside Claude Code and can draw in the interface. The permission prompt itself still appears the way Claude Code draws it, with the mod's drawing placed above it.